On demand, the Claude tool access mode that loads connectors (connected services) only after searching for the relevant ones, is best for large connector libraries of 10 or more. It is also the recommended mode when conversations are hitting length limits. Claude may take an extra step to locate the right connector before using it. All users can choose On demand on Claude, Cowork, Claude Desktop, and Claude Mobile (iOS and Android).